**Which workflow runs come back when a Managed Agents budget is lifted**

Removing a Claude Managed Agents session's budget, or changing it to a value above the consumed list cost, automatically restarts the work that the budget had paused. What paused a workflow run determines its outcome. A run halted by an interrupt remains paused, while a run halted by the budget resumes. In this beta feature, the session marks every budget-paused run that resumes with its own `workflow_run.status_running` event.